Registering a CA certificate on a tunnel from the command line takes one curl request whose JSON body carries a single public certificate as PEM text, without any private-key material. The real PEM goes where the placeholder string `"ca_certificate_pem"` stands as the value:

```bash
curl https://api.anthropic.com/v1/tunnels/$TUNNEL_ID/certificates -H 'Content-Type: application/json' -H 'anthropic-version: 2026-10-21' -H 'anthropic-beta: mcp-tunnels-2026-06-22' -H "Authorization: Bearer $ANTHROPIC_API_KEY" -d '{"ca_certificate_pem": "ca_certificate_pem"}'
```

This command calls Create Tunnel Certificate in the Tunnels API, a research preview of the Claude API that requires the `anthropic-beta` header shown.